**`Deny` and unknown permissions on `AgentCustomToolUse` (Managed Agents, Rust)**

`evaluated_permission` on an `AgentCustomToolUse` event tells a Rust client how to treat a call to one of its own tools in Claude Managed Agents (beta). `Deny` needs no action, since the server answers the call itself. A value that is absent or unrecognized means the tool should not run. The client can return `anthropic::Error::other(...)` in that case, and the session stays open.

```rust
use anthropic::types::beta::sessions::events::BetaManagedAgentsAgentEvaluatedPermission as Permission;

match &call.evaluated_permission {
    Some(Permission::Allow) => { /* run the tool */ }
    Some(Permission::Ask) => { /* send a confirmation */ }
    Some(Permission::Deny) => {} // the server answers it
    other => {
        let problem = format!("Not running {}: its permission is {other:?}", call.id);
        return Err(anthropic::Error::other(problem));
    }
}
```